**Q: My understanding is that the regulatory-legal plugin's feed config lists CourtListener alongside the Federal Register as an always-on feed. Correct?**

No. In the template that the cold-start-interview skill of claude-for-legal's regulatory-legal plugin writes, only free feeds are "always active". Each gets a row per regulator, with a source (Federal Register API, RSS or manual) and either an endpoint or "manual entry". CourtListener belongs to the paid table, which is listed only if configured:

```markdown
**Free feeds (always active):**
| Regulator | Source | URL/method |
|---|---|---|
| [name] | Federal Register API / RSS / manual | [endpoint or "manual entry"] |

**Paid feeds (if configured):**
| Service | Subscription | Alerts |
|---|---|---|
| [Paid feed provider] | [yes/no] | [alert names] |
| CourtListener | [yes/no] | [tracker names] |
```

A paid feed provider's row records alert names, and the CourtListener row records tracker names.